With the terms accepted and a cloud bucket connected, the Organization Admin at an agricultural-forecasting company still has no place for growers' requests to run under the new safeguards. He prefers clicking through a web interface to writing scripts.

What's missing is the workspace that has Enterprise Frontier Safeguards (EFS) on. In the Claude Console, working in the organization that carries customer traffic, he opens the Workspaces page at https://platform.claude.com/settings/workspaces and follows **Create workspace**. There he selects:

- **Enterprise Frontier Safeguards**
- the company's bucket, for both storage settings
- the company's customer-managed key, if it uses one

Attaching a key is permanent, so he confirms the choice first. This step applies because his company holds the bucket. A company whose customers all hold their own key and bucket skips it, along with connecting a bucket. On Amazon Bedrock, a separate setup procedure for offering EFS applies.